**Frozen references: first and second**

A frozen reference is a saved set of outputs that later variants of a Claude app are judged against in a pairwise eval. When hillclimbing (improving the app over repeated rounds), write the baseline's outputs to disk once, for example at `baseline/ref/<id>.html`, and never regenerate them; otherwise "win rate" silently changes meaning between rounds. If a variant later wins close to 100% and the metric no longer discriminates, freeze that variant's outputs as a second reference. The original stays, and both win-rate columns are carried forward.